**Changing `instructionFiles`**

`instructionFiles` is the option that sets how Claude Code's agents-md plugin loads `AGENTS.md` and `CLAUDE.md`. Changing it reloads the plugin's module. The new mode's files then appear in the next context the engine builds, which can be the next turn after the reload, a new conversation, `/clear` or a compaction. If a value typed by hand is not one of the four allowed, the transcript reports it once and the option reads as its default, `claude-md-or-agents-md`.